**Q: I work at a law clinic, and our structure looks nothing like a corporate legal department's. How does the privacy-legal plugin handle that in setup?**

It has a practice setting for government, legal aid and clinic work. When you choose it, the `cold-start-interview` skill of the privacy-legal plugin in Anthropic's claude-for-legal repository routes the interview toward a supervision model. Claude is told to cover the supervising attorney, the review mechanics for DPIAs (data protection impact assessments) and DSAR (data subject access request) responses, the sign-off chain before external communication, and any restrictions on your practice. In the escalation matrix that every skill in the plugin uses, a clinic routes to the supervising attorney.